While chasing a flaky test suite, Amara keeps seeing shortened summaries of what Claude Code's tools returned, and the line she needs is cut off. She found a switch for complete output and added it to her settings, yet the sessions don't open the way she expected.

Two Claude Code settings overlap here. `verbose` shows full tool output instead of truncated summaries. `viewMode` starts every session in one of three views: default, verbose or focus. When both are set, `viewMode` takes precedence.

So Amara should check whether `viewMode` is also set, because it wins over her `verbose` entry. She can choose the verbose view through `viewMode`, or leave `viewMode` unset and rely on `verbose`. Either key can appear in any settings file (user, project, local or managed), so there are four places to look.